Account standing is one of the factors in preserved thinking, the Claude API feature that determines which thinking blocks from earlier turns a supported model can use. A thinking block holds Claude's reasoning and is sent back by your code as part of the history. If a block comes from an account that isn't in good standing, the API can drop it.